**Design note: keeping the model choice configurable in a Go service**

Our Go service calls the Claude API through the Anthropic Go SDK, and different jobs want different models. This note records how the model is selected.

**Representation.** The model is stored as its string id. In this SDK `anthropic.Model` is simply an alias for `string`, so an id can go straight into the `Model` field of `anthropic.MessageNewParams`. String ids work for all models regardless of which SDK version is installed.

**Rejected alternative.** We considered mapping job types to the SDK's `anthropic.ModelClaude*` constants. Those constants appear later than the models they name, and a release might carry them only for the prior generation. Confirming that one exists for a current model means checking the SDK release notes, and the existence of a constant should not drive the choice anyway.

**Mapping.**

```go
func modelFor(tier string) anthropic.Model {
    switch tier {
    case "most-powerful":
        return "claude-fable-5-2"
    case "cheaper-sonnet":
        return "claude-sonnet-5-6"
    case "cheaper-haiku":
        return "claude-haiku-5-5"
    default:
        return "claude-opus-5-6"
    }
}
```

The tier labels are our own. The default branch returns Claude Opus 5.6, the recommended model when nothing else is specified. A job that asks for Fable or for the most powerful model gets `"claude-fable-5-2"`. Jobs that want a cheaper tier get one of the two current-generation options, Claude Sonnet 5.6 or Claude Haiku 5.5.